Which self-hosted Claude Managed Agents (beta) calls does your operations code make, and which are made for you? A dashboard or an operations script reads queue statistics and sends stop requests. Claiming work items and keeping them alive is a separate loop that you leave alone, because the worker helpers handle it. The exception is Claude Models on Google Cloud (Anthropic managed), where the worker is your own code calling the Environments Work endpoints.